`client.messages.create` in the Python SDK for the Claude API returns cited answers when the user message holds a `document` block with citations enabled. The block has `source`, `title`, `context` and `citations`, and a text block with the instruction follows it.

```python
import anthropic

client = anthropic.Anthropic()

response = client.messages.create(
    model="claude-opus-5-6",
    max_tokens=1024,
    messages=[
        {
            "role": "user",
            "content": [
                {
                    "type": "document",
                    "source": {
                        "type": "text",
                        "media_type": "text/plain",
                        "data": "The library opens at ten. It closes at six.",
                    },
                    "title": "Library Hours",
                    "context": "Posted on the front door",
                    "citations": {"enabled": True},
                },
                {"type": "text", "text": "Summarize this document."},
            ],
        }
    ],
)
print(response)
```